Sofia is building a note-taking assistant that connects over HTTP to whatever protected Model Context Protocol (MCP) servers her customers choose. Before it can start an authorization flow, the app needs a client ID, and she wants to know which way of getting one deserves her effort first.

OAuth Client ID Metadata Documents are the mechanism that the MCP authorization specification, version 2026-07-28, recommends supporting. Both MCP clients and authorization servers (the components that issue access tokens) SHOULD support them, following the IETF draft draft-ietf-oauth-client-id-metadata-document-00.

Sofia's app is an MCP client, so the recommendation applies to it directly. Because the requirement is a SHOULD and not a MUST, some authorization servers may lack support. OAuth 2.0 Dynamic Client Registration (RFC 7591) is deprecated but retained for backwards compatibility with those servers, and her client MAY support it as well.